A district procurement analyst is comparing vendors' claims about monitoring student chats. For each one she writes down what evidence the vendor gathered and whether the monitor is the only protection.

Her entry for MagicSchool, the K-12 AI platform, can draw on what Staff Data Scientist Chris Rohlfs told Anthropic. MagicSchool validated its moderation layer, driven by Claude Haiku 4.5, against two kinds of evidence: established external benchmarks and its own user data. Rohlfs said the company found that the layer accurately flags concerning cases without overflagging benign content, and that it outperformed alternative moderation services at the speed and volume MagicSchool requires. On her second question, he described the layer as an additional check among multiple layers of defense, which include prompting that is regularly tested across real and synthetic edge cases. These findings are MagicSchool's own.